An insurance-quote assistant collects details on Claude Haiku 5.5 and needs a stronger model for unusual cases, ideally one that continues from the reasoning already done. The developer was about to write a handoff summary by hand.

With preserved thinking, the app replays Claude Haiku 5.5's `thinking` blocks unchanged in `messages`, and a model that reads them receives that reasoning. Six other models read these blocks: Claude Opus 5.5, Claude Sonnet 5.5, Claude Fable 5.2, Claude Mythos 5.2, Claude Opus 5.6 and Claude Sonnet 5.6. No other model does, so Claude Opus 5 or Claude Fable 5.1 would be a poor target.

Escalating to any of the six keeps the reasoning on every platform that offers both models. Older threads are covered as well, because a move from Claude Haiku 4.5 to Claude Haiku 5.5 also keeps it.